Kwame is defining a data type for the reply his backend gets after replacing the secret that signs its incoming event deliveries. He has guessed at fields for an ID, a timestamp and the previous value, and wants the real shape.

The Claude API reply is smaller than his draft. A successful (200) call to `POST /v1/organizations/webhooks/{webhook_endpoint_id}/regenerate_signing_secret` returns a `BetaOrganizationWebhookEndpointSigningSecret` object, which represents an organization webhook endpoint's new signing secret. Its one field is the string `signing_secret`:

```json
{
  "signing_secret": "signing_secret"
}
```

From that point on, webhook deliveries are signed with the new value and the old one no longer works. No other response returns it, so Kwame's code should store it right away. The endpoint is in beta and needs `anthropic-beta: webhooks-2026-10-07`. Anthropic turns the feature on for each organization, and organizations with HIPAA readiness enabled cannot use it.